**I figured approving a Claude Enterprise usage request is a yes/no toggle that grants whatever the person wanted. Why does it take an amount?**

Because the member never names a figure. A spend limit increase request carries no requested amount, so the admin chooses the new limit at approval time. In the Spend Limits API, `POST /v1/organizations/spend_limit_increase_requests/{id}/approve` does two things for a pending request: it writes a per-user spend limit for the requester at the `amount` you supply, and it moves the request to `approved`.

The amount is a string in minor currency units, so `"75000"` means $750.00 USD. Setting the limit directly with `POST /v1/organizations/spend_limits` doesn't transition a pending request. Approval needs an Enterprise Admin API key with `write:spend_limits`, for Claude Enterprise organizations only.